Across all the platforms that list client-side fallback, four Claude models appear every time: Claude Opus 5.5, Claude Opus 5, Claude Sonnet 5.5, and Claude Haiku 5.5. Client-side fallback is SDK middleware, in beta and limited to the Messages API, that retries a refused request on other models. These four are supported on the Claude API, both Claude Models on Google Cloud options, Amazon Bedrock, Amazon Bedrock (bedrock-runtime), Claude Platform on AWS, and Microsoft Foundry whether it's hosted on Anthropic or on Azure.